# How to Set Up a Project in Claude

These steps create a project in the Claude apps and prepare it for its first chat. The running example is a flower business that needs brand guidelines.

1. **Start a new project and name it.** "Flower Shop Brand Guidelines" is a suitable name.
2. **Describe the project and what it should achieve.** For example: "I would like to make brand guidelines to write a series of case study blogs for my flower business."
3. **Choose visibility and confirm creation.** Private is for personal use, and public is for team collaboration. Sharing with other members of an organization requires a Claude for Work plan (Team or Enterprise).
4. **Write project instructions.** Instructions tell Claude how to respond: tone, expertise level, response style, desired outcomes, or more context on the goal. The flower business might write, "When providing the brand guidelines, explain the thought process and highlight tone and brand application." Save them. From then on they apply to all chats in the project, working together with your user preferences. The older "Use style" menu has been deprecated, and Skills now do that job.
5. **Fill the knowledge base.** Upload PDFs, documents, CSVs or text files, or connect to Google Drive. Claude uses whatever you add here as context in every chat within this project. Existing branded materials belong here, so that Claude can reference them in its responses.
6. **Pin the project** if you want quicker access to it. Earlier versions of the project page called this starring.

The setup can be changed later. You can edit the project's details, archive the project or delete it.